A change advisory board (CAB) review needs a change record, and a deployment may need its risks and rollback steps written down beforehand. Stakeholder communications for a rollout also need planning, and a proposed change to a system or process may require sign-off. These are the uses that Anthropic lists for the change-request skill, invoked as `/change-request`, which is part of the Operations plugin in the knowledge-work-plugins repository.